Test expectations are the sticking point for a developer writing an export tool at a marine-equipment supplier. The company's Claude Enterprise tenant links claude.ai organizations and Claude Console organizations, and she can't decide which calls should return records from both.

The Compliance API splits these calls into two families with different reach:

| Family | Endpoints | Reach |
| --- | --- | --- |
| Directory | organizations, users, roles, groups | every linked organization of either kind, for a key that covers the parent organization |
| Content | chats, files, projects, project attachments, sessions | Claude Enterprise data only |

The parent organization is the tenant's top-level container, and the wide directory view depends on the key covering it. Her tests can then expect users from both claude.ai and Claude Console organizations, while content assertions should expect Claude Enterprise data alone. Both families require a Compliance Access Key with the relevant scope.